etoro, the multi-asset social trading and investing platform, has put AI at the center of how fixes reach traders. According to etoro, bug fixing is now 19 times faster, taking 2.5 hours against 48. The company also says that the most requested fixes reach users' phones in one to five days. These figures are etoro's own and appear in Anthropic's case study of its 2026 work with Claude.